An animal shelter's volunteer coder, Dagny, gave her assistant two functions: one that records how positive a post sounds and one that adds numbers. Posts containing figures keep getting added up when she wanted them scored.

This can happen in the Claude API when several tools are offered, `tool_choice` is `{"type": "auto"}` (Claude decides about tool use) and the prompt isn't well written. The Claude Cookbook "Tool choice" notebook (published May 15, 2024) showed it deliberately. Given "I love my cats! I had four and just adopted 2 more! Guess how many I have now?", `claude-haiku-5-5` called the `calculator` tool with `num1=4` and `num2=2` instead of `print_sentiment_scores`.

Dagny can write a detailed prompt, or on Claude Haiku 5.5 force the scoring tool with `tool_choice={"type": "tool", "name": "print_sentiment_scores"}`. Forcing returns a 400 on Claude Opus 5.5, Claude Sonnet 5.5 and Claude Fable 5.1.